**What happens to an OpenShell sandbox between messages**

A security engineer wants an agent confined by rules she can read in a file. Testing the `openshell/` self-hosted sandbox demo in anthropics/claude-quickstarts, she sends a follow-up message and sees a different log word than the first time.

In this demo, the host's `on-work.sh` script runs `ant beta:worker run` inside an NVIDIA OpenShell sandbox confined by `policy.yaml`. The script pipes the per-session token to the worker over stdin.

Each sandbox belongs to its Managed Agents session. When the worker exits, `on-work.sh` stops the sandbox, and it restarts that sandbox for the session's next message. The first run logs:

```
[on-work] session=sesn_... work=sesn_... sandbox=shs-... (creating)
```

A later message to the same session ends that line with `(restarting)` instead, which is what she saw. Each run closes with `[on-work] session=sesn_... worker exited rc=0, stopping shs-...`.